An on-call engineer at a logistics company opens a trace and sees Claude work listed under two different service labels. He needs to know which steps ran in his team's process and which ran at Anthropic. In OpenTelemetry tracing of Claude requests, the `service.name` resource attribute answers that. The value set on the application's `TracerProvider` is how the observability backend labels spans from the `anthropic` Python SDK:

```python
provider = TracerProvider(resource=Resource.create({"service.name": "shipment-assistant"}))
```

Spans produced by the Claude API on Anthropic's side arrive labeled `claude-platform`. Those server-side spans are available on the Claude API only, and they reach the backend through a destination (an OTLP HTTPS endpoint and auth header) registered in the Console. Both halves are in beta, so span names and attributes can change between versions.